**Q: I thought `anthropic-workspace-id` was mandatory when retrieving a memory store, since stores belong to a workspace. Which headers does this call take?**

It's optional. The Claude API's beta Retrieve a Memory Store endpoint, `GET /v1/memory_stores/{memory_store_id}`, defines three header parameters, and all three are marked optional:

- `anthropic-version`, a string
- `anthropic-beta`, an array of `AnthropicBeta` values
- `anthropic-workspace-id`, a string

You're right that a memory store, the container for agent memories in Claude Managed Agents, is scoped to a workspace. Still, Anthropic's example requests differ on the workspace header: the Claude Platform on AWS example sends `anthropic-workspace-id`, the `api.anthropic.com` example omits it, and the Google Cloud (Anthropic managed) example places the workspace ID in the URL path. All three examples send `anthropic-version` and `anthropic-beta`, plus authentication.